When a startup has several needs that AI agents could meet, it faces a choice between building a separate solution for each one or building a foundational capability that covers many of them. Anthropic favors the second path. Its article "Building AI agents for startups" tells teams to invest in agent capabilities that address multiple problems, advice it gives under the heading "Developing multi-purpose capabilities".